**`updated_at` triggers for a Claude Enterprise plugin, with exceptions**

`updated_at` on a Plugins API plugin object in Claude Enterprise tracks versions and pinning. It changes when the served version (the one members get) changes and when the plugin becomes pinned, the point at which `served_version_pinned` goes from `false` to `true` and stays there. Storing a new version normally changes it too, but a waiting version changes it on becoming served and not necessarily on being stored. Edits to installation settings, edits to shares, and a change to `content_scan` alone leave it as it was.